**Thinking blocks come back with a signature but no text (Claude API)**

A developer inspects a Claude API response and finds thinking blocks, each with a signature, but the thinking field is blank. The usual cause is the model's display default: many Claude models use `"omitted"` unless the request says otherwise, and that mode returns no reasoning text. To get readable text, put `"display": "summarized"` inside the request's `thinking` parameter, next to any other thinking settings already there. The control involved is `thinking.display`.

```json
"thinking": { "display": "summarized" }
```